**Inconsistent results from a long prompt or a complex task**

When an application built on the Claude API sends a long prompt or a complicated assignment and Claude doesn't handle it consistently, the shape of the request is worth examining. Work of this kind can be broken into smaller steps that are sent in sequence, each covering one part of the job. The pattern is known as a chaining workflow, and hard-to-handle long prompts and complex tasks are the cases in which it becomes especially valuable.